Token counts look high for a geocoding-API company's internal data helper. A one-line question about an ad campaign drags in the table descriptions for billing, deals and product usage, because they all share a single file.

When one Agent Skill (a folder of instructions and resources headed by `SKILL.md`) spans several subject areas, the pattern to choose is domain-specific organization. Anthropic's BigQuery example gives each area its own file:

```
bigquery-skill/
  SKILL.md          (overview and navigation)
  reference/
    finance.md      (revenue, billing metrics)
    sales.md        (opportunities, pipeline)
    product.md      (API usage, features)
    marketing.md    (campaigns, attribution)
```

For the campaign question, Claude needs only `marketing.md`. A question about sales metrics calls for the sales schemas, with finance and marketing data left unread. Because only the relevant domain's file is loaded, token usage stays low and the context stays focused on the subject that was asked about.